Claude Code 1.0.53 changed how much of an @-mentioned file is kept before truncation. Claude Code is Anthropic's agentic coding tool for the terminal, and an @-mention is a reference to a file made with the `@` character. Before this release, @-mention file truncation happened at 100 lines. Version 1.0.53 updated the limit to 2000 lines, twenty times the earlier figure.